"Why was that step refused when nobody pressed anything?" asks the owner of a small web-hosting reseller, whose agent tidies up customer sites. The developer wants the activity feed to show a reason next to each refusal.

The tool runs in Claude Managed Agents (a beta API, under `client.beta` in the TypeScript SDK) with `permission_policy: { type: 'auto' }`, under which the server can deny a call by itself. The tool-use event then has `evaluated_permission === 'deny'`, and the reason sits at `evaluation.evaluated_permission.reason_code`. Its value is `'high_risk'` or `'indeterminate'`, and the feed can map each to a short label while passing any unrecognized code through unchanged.

No approval button belongs beside these entries. A server-denied call never enters the `user.tool_confirmation` flow that answers pending calls. The agent gets an error tool result, the session carries on, and a confirmation sent for that call returns a 400.